In the Zoom plugin for Claude, the rest-api skill's `references/accounts.md` file is meant for endpoint discovery and inventory of the Zoom Accounts API. The same skill's `examples/` folder, which the file refers to as `../examples/`, has a different job: it shows orchestration patterns. The reference states that the examples are not the canonical source of path names, so path names should come from the reference file.